The script behind a florist's wholesale ordering agent passes every shell request straight to execution. A request to reset the shell raises an exception, and a blank request silently looks like success.

Anthropic's orchestration mode example for the Claude API (Python SDK) validates the `bash_20250124` tool's input first. Its handler returns `(output, is_error)`:

```python
def handle_bash_block(block) -> tuple[str, bool]:
    if block.input.get("restart") is True:
        return "Shell restarted.", False
    command = block.input.get("command")
    if not isinstance(command, str) or not command:
        return "bash error: no command was provided.", True
    return run_bash(command)
```

`restart` is checked first and is not an error. A missing, empty or non-string `command` is rejected. `run_bash` is the example's unsandboxed local executor.

Each call runs in a fresh subshell, although the `bash_20250124` contract describes a persistent session. A production agent should use a long-lived shell so that working directory, environment and `restart` behave as documented.